**Does the Claude customer support chatbot tutorial use Node? I was about to run npm install.**

No, it's a Python project. Anthropic's "Customer support agent" guide for Claude Platform needs Python 3.10 or later and three packages: `anthropic`, `streamlit` and `python-dotenv`. One command installs all of them:

```bash
pip install anthropic streamlit python-dotenv
```

The other prerequisite is a Claude API key, which you provide by setting the `ANTHROPIC_API_KEY` environment variable. Check your interpreter version before installing, since anything older than 3.10 falls short of the stated requirement. With the key set and the three packages in place, you have everything the guide lists as a prerequisite.